A developer who sends the `fallbacks` field on the Claude Messages API may see a refusal returned where another fallback attempt was expected. If the request involves a schema, that outcome is a known possibility of server-side fallback, the beta feature that retries refused requests on other models. In certain cases the API stops and returns the refusal without trying further. The two features that can produce this result are strict tool use and structured outputs.